The timeline check, third among the first checks in the On-Call Kit's fictional example merge-queue reference (Anthropic's anthropics/oncall-kit), asks what changed during the incident window. It looks for four kinds of change: pipeline-definition merges, CI-infrastructure deploys, flag ramps and runner capacity events. The reference says where to pull them from using capability placeholders rather than vendor names:

```
(sources: {{deploys}}, {{flags}}, {{code}})
```